**Q: We like to pin versions of everything. How do I pin the MCP connector on the Claude API, given that its type string never seems to change?**

Pin it with the `anthropic-beta` header. The MCP connector is a server tool whose `type` is always the plain string `mcp_toolset`. Most Anthropic-provided tools put a `_YYYYMMDD` suffix in the `type`, but this one carries its version in the header. There are three header values:

- `mcp-client-2026-11-21`
- `mcp-client-2026-09-15`
- `mcp-client-2025-11-20`

Send one that your platform accepts, and confirm that acceptance before you pin a value. To move to another version, change the header and leave `"type": "mcp_toolset"` as it is.